The AI policy that Claude drafted for a senior meals charity is finished, but development director Luis now has to explain it to three groups: staff, trustees and supporters. He has opened a blank slide file and stalled.

Follow-up prompts in the same Claude conversation can produce these materials. For staff, Luis asks for training slides and handouts with policy highlights, practical examples, common scenarios, and decision trees for when to use AI versus when to escalate to human judgment. For trustees, he asks for a PowerPoint presentation introducing the policy, covering key provisions and rationale, the implementation timeline and how compliance will be measured. For supporters, he can write:

```
Help me draft messaging for donors explaining our approach to AI - emphasizing data protection, ethical use, and mission alignment. Include language for annual reports, website FAQs, and responses to direct questions.
```